**Q: How do I confirm that linking my Claude plan to the Console worked? My teammate, meanwhile, says the option doesn't show up for her at all.**

Open the Billing page in the Claude Console at `platform.claude.com/spending/billing` for the linked organization. The API credits included with a Max, Ultra, or Team plan are listed in the **Promotional credits** section, along with their amount and expiry date.

Your teammate's case points to eligibility. Subscribers who aren't eligible don't see API credits in their claude.ai settings page. Free, Pro, and Enterprise plans aren't eligible, for example. If she believes she should qualify and the API credits still don't appear, she should contact support.